A farm-equipment marketplace wants GitHub Actions to update its Claude agents without a stored API key. Workload Identity Federation fits: the job exchanges a GitHub identity (OIDC) token before running `ant apply`, the `ant` CLI command (version 1.30.0 or later) that syncs files to Claude API resources.

The job needs two permissions. `id-token: write` requests the identity token, and `contents: write` pushes the lockfile, `claude-lock.json`. Four environment variables name the federation rule, organization, service account and token file:

```yaml
permissions:
  id-token: write
  contents: write
env:
  ANTHROPIC_FEDERATION_RULE_ID: fdrl_...
  ANTHROPIC_ORGANIZATION_ID: 00000000-0000-0000-0000-000000000000
  ANTHROPIC_SERVICE_ACCOUNT_ID: svac_...
  ANTHROPIC_IDENTITY_TOKEN_FILE: /tmp/gha-jwt
```

Before the apply, a step writes the token into that file:

```bash
curl -fsS -H "Authorization: Bearer $ACTIONS_ID_TOKEN_REQUEST_TOKEN" \
  "$ACTIONS_ID_TOKEN_REQUEST_URL&audience=https://api.anthropic.com" \
  | jq -r .value > "$ANTHROPIC_IDENTITY_TOKEN_FILE"
```